To check which prospects are interested, which are booked and which are won, a user of the Meerko outbound email plugin has one component to turn to. The same component also shows what needs the user's attention. On Meerko's Claude marketplace listing it appears under the name pipeline, one of five components that all use the Meerko MCP (Model Context Protocol) server.